Not every **Claude can’t read your saved key** banner in Claude Desktop on third-party (3P) means retyping the API key. On Linux the app may launch at login ahead of the keyring, and on a Mac the user may have dismissed the keychain prompt. When secure storage was merely unavailable at launch, no re-entry is needed. For an inaccessible macOS keychain, the user gives their password or clicks **Allow** if macOS asks at the next launch, and re-enters the key only if the banner remains. The first step in both cases is restarting the app, once secure storage is available.